A missing or tiny output file calls for a second render run. To catch this, Claude lists the output directory `$OUTPUT_DIR` once rendering finishes and verifies that every document appears in two forms, `.docx` and `.html`; when one is absent or tiny, it repeats the command below. The skill that prescribes this verification on its Word path is `k12-lesson-plan-creation` in the GitHub repository anthropics/k12-teacher-skills.

```bash
bash scripts/render_all.sh lesson.json "$OUTPUT_DIR"
```